**Async tools on the Messages API: what they need and where they run**

Async tools let an application answer a slow custom tool call at once, so that Claude keeps working while a build or test run finishes. The feature lives in the Messages API, at `/v1/messages`, and it has two visible parts in a request. The application replies to the tool call with a `tool_result` block whose `status` is `"running"`, which leaves the call open. It also declares the wait tool in the `tools` array. Claude calls the wait tool when it has nothing else to do or say until a result arrives.

Support is limited to select models, and each platform has its own list. A model that accepts async tools on the Claude API does not necessarily accept them on Amazon Bedrock, Claude Platform on AWS, or Microsoft Foundry (hosted on Azure).

The Claude API list has 14 models:

- Fable: Claude Fable 5.2, Claude Fable 5.1, Claude Fable 5
- Mythos: Claude Mythos 5.2, Claude Mythos 5.1, Claude Mythos 5
- Opus: Claude Opus 5.6, Claude Opus 5.5, Claude Opus 5, Claude Opus 4.8
- Sonnet: Claude Sonnet 5.6, Claude Sonnet 5.5, Claude Sonnet 5
- Haiku: Claude Haiku 5.5

Three other platforms match that list exactly: Claude Models on Google Cloud (Anthropic managed), Claude Models on Google Cloud (Google managed), and Microsoft Foundry (hosted on Anthropic).

An application on the Claude API doesn't have to hard-code these names. The Models API reports a `capabilities.async_tools.supported` value for a model, and code can read it before sending a request.